Whenever Marcus asks Claude for a change in a GitLab issue, he pastes the same paragraph at the end: how functions are named, which folder holds tests, and that user input must be validated. When he forgets, he has to repeat the rules in follow-up comments.

Those standing rules have a home in Claude Code for GitLab CI/CD, a beta integration maintained by GitLab. A `CLAUDE.md` file defines coding standards, security requirements and project conventions, and Claude reads it during runs and follows it. Marcus creates the file at the repository root and moves his paragraph there:

```markdown
- Name functions in camelCase.
- Put tests in the tests/ folder.
- Validate all user input.
```

The file should stay focused and concise. Claude's merge requests still need review like those of any other contributor.